SEP-1686, the Model Context Protocol (MCP) Tasks proposal created on 2025-10-20, covered the test execution use case only in part. The ideal for that case was tool polling driven by the host application for intermediate results, so that a client could be notified when a long-running tool completed. The proposal did enable polling but did not fully support the scenario. It noted that the Task execution model could be extended to do so, and treated that extension as future work.